**Reading suggestions and counts from an MCP completion response**

A Model Context Protocol (MCP) server may return three suggestions while ten matches exist, and its reply to `completion/complete` can say so:

```json
"result": {"resultType": "complete", "completion": {"values": ["python", "pytorch", "pyside"], "total": 10, "hasMore": true}}
```

The suggestions are in `values`. The number of matches appears in `total`, and the boolean `hasMore` shows that further results are available. A server can leave out either of those last two fields, since both are optional. All three belong to the `completion` object of the data type named CompleteResult.